Uploaded code makes a Claude Code cloud session unshareable on Enterprise and Team plans. The reason is access: no way exists to check who is allowed to see code that was uploaded. Anyone on those plans who wants to share work on that code should start a new session whose repository is on github.com and wasn't uploaded, then share that session.